How many refusals came back helps decide how to retry them. When a Claude batch returns just two results with the stop reason `refusal`, the wait for another batch can be skipped altogether. A second batch aimed at a different model remains possible, but for a small count the fitting option is to send that model normal Messages API requests.